Six years back and one minute forward mark the time range of organization event data in Anthropic's Compliance API. If an admin changes a project at 10:00, that event can be queried by 10:01, and it stays in the record for 6 years. Both figures belong to the Activity Feed, the part of the Compliance API that logs events such as authentication, file uploads, and administrative actions. Its history generally begins when the organization first enabled the Compliance API.